**I reopened an old Claude Code conversation in VS Code and the beginning is gone from view. How do I see what was said earlier?**

Use Show older messages. Anthropic added it to Claude Code for VS Code in the week of December 14–18, 2026, and it brings earlier messages back. It applies in two situations: when you reopen a compacted session, and when you are working in a very long one. Anthropic counted this among the highlights of its weekly changelog post dated Dec 19, 2026.